The product lead for a city parking app has settled on the Claude Haiku family for answering drivers' messages about permits, and leaves the developer to work out which Haiku that means.

Two Haiku models are current, and both are Active. Claude Haiku 5.5 is called as `claude-haiku-5-5`; it takes up to 1M tokens of context and has a max output of 128K tokens. Claude Haiku 4.5 is called as `claude-haiku-4-5`; its context window is 200K and its max output is 64K. Short permit questions fit within either set of limits, while a prompt above 200K tokens or a reply above 64K tokens needs Claude Haiku 5.5. The IDs differ in one more way: only Claude Haiku 4.5 has a dated full ID, `claude-haiku-4-5-20251001`. Claude Haiku 5.5 has its alias and no dated form, so no date should be added to it.